A display problem in Claude Code might come from the rewritten terminal renderer, which is still rolling out. Opting out tests that idea: from v2.1.326, `CLAUDE_CODE_NEW_RENDERER` takes `0` to leave the rewritten renderer and `1` to join it. It is also possible to stay on the rewritten renderer while going back to the earlier painting code. For that, v2.1.341 or later reads `CLAUDE_CODE_NEW_PAINTER`, where `0` means earlier painting code and `1` means the rewritten version.

```bash
export CLAUDE_CODE_NEW_RENDERER="1"
export CLAUDE_CODE_NEW_PAINTER="0"
claude
```